Claude Models on Google Cloud comes in two offerings, and their OpenTelemetry tracing support is not the same. Claude Models on Google Cloud (Anthropic managed) covers the Messages API and Managed Agents. Claude Models on Google Cloud (Google managed) lists only the Messages API. OpenTelemetry is the vendor-neutral standard used to record requests as traces, and wherever an API is listed for it, all Claude models are supported.